**Model and platform coverage for the Safety Cases API**

*We use `claude-opus-5-6` on the Claude API and `claude-sonnet-4-6` on Claude Platform on AWS. Is the Safety Cases API limited to the newest models, or out of beta on any of them?*

Both models are supported, and neither is out of beta. The Safety Cases API, which lets your tools list, read, and respond to Safety Cases as part of the Compliance API, is in beta on every model. Its Messages API support is in beta for all models on three platforms: the Claude API, Claude Platform on AWS, and Claude Models on Google Cloud (Anthropic managed).

Some details vary by platform. For example, AWS and Google Cloud organizations can send 40 message reads per minute.